Spending the most did not buy a correct answer in Anthropic's 10-problem BrowseComp browsing comparison: the $84 USD run at the top of the cost range was wrong. It came from Claude Fable 5 alone, which was right in 68 of its 70 runs. The other configuration's costliest run, out of 50, was $42 USD, a figure with a measurement band of about 20%. Problems were picked so that every run of that configuration was correct. It was an orchestrator, meaning Claude Fable 5 delegating to one Claude Sonnet 5 worker on the Claude Platform.